**I'm new to OAuth. What does my installed app have to do itself for Sign in with Claude, and can it use a pushed authorization request?**

In Sign in with Claude (beta), the app on the device generates `state`, `nonce`, and the PKCE code verifier (the secret later sent with the code) and stores them locally. It opens the authorization URL in a browser, receives the callback, and checks `state` and `iss` itself. The decoded `iss` must be exactly `https://identity.anthropic.com/users`.

A pushed authorization request (PAR) sends the values to `auth.claude.com` ahead of the redirect. For a confidential client it needs the client assertion, a short-lived JWT that the app doesn't hold, so such an app puts the values in the URL.